Strict validation that runs only when needed, debugging hooks meant for a short time, behavior specific to one project, and feature flags for hooks all call for a Claude Code hook that can be switched on and off. The switch is a flag file or a configuration check, and users need to know how to operate it, so the plugin README should document it. The plugin-dev hook-development skill gives these use cases and that advice for what it calls temporarily active hooks.